HTTP statuses 408, 409, 429 and the 5xx range are the ones the client treats as retryable, with delays that are both jittered and capped. Hand-written public code layered on the generated client, called a helper, must apply that same policy whenever it runs its own retry loop. The requirement appears among the client library design rules in `CLAUDE.md` of the `anthropic-sdk-typescript` repository.